**How to rewrite `narrative.md` after a hill-climbing round**

In the `/claude-api hillclimb` loop, which tunes a Claude app against a fixed eval round by round, `narrative.md` is a model-authored executive summary. It covers every harness change made so far and what each one did, not only the most recent.

1. **Wait for the score.** The rewrite happens after the round is scored, and a score is not reportable until the last case is in. Early readings can show a direction that reverses when the batch finishes. Any number given sooner must be marked `N/total`.

2. **Read the whole history.** Each round has a directory `vN/`. Go through all the `vN/change.md` rationales and all the `vN/summary.json` results.

3. **Put the status table first.** This is the table with one row per round giving the change, scores, performance and cost. Update it and place it at the top of the file. It serves as the per-round record and is on disk even for headless runs.

4. **Write one short paragraph below it.** Name the variant that currently leads and explain the lead in terms of the changes. For example: "v4 has the best recall, but v3's prompt tightening traded a little recall for precision and nets the higher overall score."

5. **Replace the file, do not append.** The old contents are overwritten wholesale, because the file is a snapshot of the story to date and not a log that grows each round.

The result is a file with exactly one table and one current paragraph, whether the loop has finished two rounds or ten.